**How do I declare what a pinned model supports in Claude Code?**

*Model ID is pinned via env var. Need to tell Claude Code it handles effort and thinking. Format?*

Use the `_SUPPORTED_CAPABILITIES` environment variable for that model family. It takes a comma-separated list of the capabilities the pinned model supports, for example `effort,thinking`. There are four:

- `ANTHROPIC_DEFAULT_FABLE_MODEL_SUPPORTED_CAPABILITIES`
- `ANTHROPIC_DEFAULT_OPUS_MODEL_SUPPORTED_CAPABILITIES`
- `ANTHROPIC_DEFAULT_SONNET_MODEL_SUPPORTED_CAPABILITIES`
- `ANTHROPIC_DEFAULT_HAIKU_MODEL_SUPPORTED_CAPABILITIES`

Each one describes the model pinned for its own alias (`fable`, `opus`, `sonnet` or `haiku`), so choose the variable that matches your pin. For a pinned Opus model, `~/.claude/settings.json` would contain:

```json
{
  "env": {
    "ANTHROPIC_DEFAULT_OPUS_MODEL": "<opus-model-id>",
    "ANTHROPIC_DEFAULT_OPUS_MODEL_SUPPORTED_CAPABILITIES": "effort,thinking"
  }
}
```

The value is a single string with commas between the capability names.